Thomson Reuters builds the software and research tools used by legal, tax, accounting and compliance professionals. Its AI-powered platform is called CoCounsel. When Anthropic published its Q&A with Thomson Reuters CTO Joel Hron, CoCounsel had recently crossed one million users, which the Q&A said made it one of the most widely adopted AI tools in professional services.